**Q: I was taught that end-to-end cases are always the best design. Any reason to split them up for a Claude API research assistant?**

It depends on the question the eval has to answer. A case that requires retrieval, reasoning and formatting together is fine for a headline number. Its limit is diagnosis: the case shows 0 whenever any one of the three breaks, so fetching the wrong document, drawing a bad conclusion and misformatting a right answer all look identical. If you want to know why two variants differ, use one capability per case, for example a reasoning case that supplies the document and tests only the conclusion. Keep the bundled cases where an overall score is all you need.